**The attribution rule in a report with chat and session tags**

A report with chat and session tags, available from the Usage and Cost Analytics API in beta for eligible Claude Enterprise organizations, decides where usage goes by looking at where it happened. Inside a claude.ai project, the project's value for the tag gets the usage. Outside a project, the value set on the chat or session itself gets it. A tag value is the setting of a tag key, such as `CC-4410` for `cost_code`.